The non-lawyer gate in the ip-legal infringement-triage skill (Anthropic's claude-for-legal repository) has Claude read `## Who's using this` before issuing output. If the role is Non-lawyer, Claude warns that the output is a research triage, not legal advice. The warning names Rule 11 sanctions for a baseless assertion, declaratory-judgment exposure for a threatening letter, treble damages on the patent side, and fee awards in unfair-competition cases. The triage is then delivered with a 1-page attorney brief covering the right at issue, posture, facts and evidence, factors, defenses and three questions to ask.